**Time limit on results under programmatic tool calling**

Programmatic tool calling lets code that Claude runs call your tools through the Claude Messages API, and that code waits about 4 minutes for each result. Because these calls can't be async, longer work needs a different approach. Within the window, return a final result stating that the work continues, then let Claude fetch the output through a later tool call. A JSON example:

```json
{ "type": "tool_result", "tool_use_id": "toolu_04", "content": "Export job 7 is still in progress. Check it with a later call." }
```